**When the environment restricts web search and web fetch**

Self-hosted sandboxes and `unrestricted` environments place no limit on the web tools of Claude Managed Agents (beta), but `limited` environments do. There, an empty host list leaves both tools returning nothing, and a tool lacking its own domain list is confined to the listed hosts. Adding a host for a tool's sake lets sandbox code reach it too. The list is `allowed_hosts`, shown in a Python SDK call on the SDK client `client`:

```python
environment = client.beta.environments.create(
    name="support-agent",
    config={
        "type": "cloud",
        "networking": {
            "type": "limited",
            "allowed_hosts": ["help.example.com"],
        },
    },
)
```